A global or multi-region endpoint is what a team leaving Claude Opus 4.6, 4.5, or 4.1 should use to call Claude Opus 5.6 through Claude Models on Google Cloud (Google managed). Two other cloud tasks don't depend on the model you are leaving. Creating a deployment hosted on Anthropic is the task for Microsoft Foundry users, and reviewing the endpoint and regional prefix is the one for Amazon Bedrock users.